**Which environment variables does a Zoom Video SDK iOS app need, going by the Zoom plugin for Claude?**

The partner-built Zoom plugin in Anthropic's knowledge-work-plugins repository has an iOS environment variables reference inside its video-sdk skill, and it marks three variables as required:

- `ZOOM_VIDEO_SDK_KEY`
- `ZOOM_VIDEO_SDK_SECRET`, which is required on the server only
- `VIDEO_SDK_TOKEN_ENDPOINT`

Two more appear in the same table with the label "Runtime" in place of "Yes": `VIDEO_SDK_SESSION_NAME`, the session or topic identifier, and `VIDEO_SDK_USER_NAME`, the display name used in the session. The key and secret come from Zoom Marketplace, while the token endpoint comes from your own backend config.